**Q: I have timing data from a message thread experiment on the Claude API. Which numbers do I actually compare?**

Read time to first token (TTFT) over the calls after each conversation's first. Those are the calls a message thread affects, because they send only their new messages.

Count failed continues and retries in. A continue that can't go on sends the whole conversation again, which is slower than having no thread, so filtering those calls out would overstate the gain.

Put request bytes per call beside the TTFT figures. Bytes vary far less than seconds, so they give a steadier view of whether the thread is shrinking requests when the timings are noisy.